**Security owns a filtering proxy between us and the Claude API, and they may refuse to loosen it. If they do, are we stuck on self-hosted Claude Managed Agents 0.16.0?**

You have a fallback. First, here is what to request: for an upgrade from 0.16.0 or earlier, a proxy that filters requests to the Claude API needs to let two things through:

- the `anthropic-beta` header
- the `thinking.block_binding` field

If either is blocked, model calls from the new release can fail. Should the proxy's owners be unable to allow them, turn off earlier thinking in self-hosted Claude Managed Agents instead. Settle this while the old release is still running, and make any settings change in the new release's files only.